Halfway through connecting a bucket to his university lab's Claude organization, Tomás notices that he typed "reserch" in its label. The storage still shows `{"type": "pending_configuration"}` as its status, so he has left himself a sticky note to fix the typo once setup is finished.

He can drop the note and fix it now. The Claude API's beta Update External Storage endpoint works on External Storage in any status, `pending_configuration` included. External Storage is a bucket in the organization's own cloud account that receives inference data from Anthropic. Tomás sends `POST /v1/organizations/external_storage/{external_storage_id}` with the header `anthropic-beta: efs-2026-10-01` and this body:

```json
{"display_name": "research"}
```

Clearing a name has the same freedom from status: `"display_name": null` is accepted whatever state the storage is in.